The `/ip-legal:fto-triage` skill, part of the ip-legal plugin in Anthropic's claude-for-legal repository, includes a non-lawyer gate. Before Claude issues a freedom-to-operate triage, it is instructed to read `## Who's using this`. If the Role is Non-lawyer, Claude states, "This output is a research triage, not legal advice." The notice goes on to say that launching, continuing to sell, or investing in the product on the triage alone has legal consequences, including strict liability for patent infringement with enhanced damages for willfulness, and that patent counsel needs to evaluate before the user moves.